**Half my team runs Claude Code through Amazon Bedrock, and one person uses a Console API key. None of their sessions show up in the Compliance API. Did we misconfigure something?**

Those gaps are expected. Capture of local sessions, meaning sessions on users' machines, is tied to the Compliance API being enabled for your organization, and it applies while users are signed in with their Claude Enterprise account.

The session endpoints do not return Claude Code sessions authenticated with a Claude Console Developer API key. They also leave out Claude Code sessions run through a third-party cloud platform, such as Amazon Bedrock, Claude Models on Google Cloud (Google managed), or Microsoft Foundry. Both of your cases fall under these exclusions.